**Q: Setup finally passed on our Claude Enterprise MCP tunnel with the new setup token. Am I done?**

Some cleanup remains. First complete whatever install or procedure the failed setup interrupted. Next, have an Owner go to **Setup tokens** and revoke every setup token you got for this install that isn't already revoked. On Helm, also delete any `tunnel-setup` Secret.

Then check the tunnel's certificate authorities (CAs). The timing varies. If setup added a CA, or the procedure you're in goes on to serve a new certificate, wait until that certificate is being served. In all other cases, check them immediately. On research preview tunnels in claude.ai, these steps apply only on release 3.0.0 or later.